Priya maintains a company directory service and wants a working model to copy before she builds a connector that lets an AI assistant look people up. She needs it to run on her laptop during development and over the network later, without keeping two codebases.

The Node/TypeScript MCP Server Implementation Guide (SDK v2), in the mcp-builder skill of Anthropic's anthropics/skills repository, includes a complete example that fits. It is one file: a Model Context Protocol (MCP) server for a placeholder "Example API" with two tools, `example_search_users` and `example_get_user`. The search tool shows pagination, a character limit and two output formats, and the lookup tool shows an `outputSchema`.

The same file serves both transports. By default it uses stdio, reading requests on stdin and writing responses on stdout. When the environment variable `TRANSPORT=http` is set, it serves Streamable HTTP instead.